**Q: Reading the Zoom plugin's SaaS example, I take it the random `state` value is there to stop cross-site request forgery. Have I got that right?**

You have. The SaaS OAuth guide in the partner-built Zoom plugin, in Anthropic's knowledge-work-plugins repository, uses the OAuth `state` parameter to prevent CSRF attacks. The app generates the value with `crypto.randomBytes(16).toString('hex')`, stores it in the session, and verifies it in the OAuth callback.

```javascript
const state = crypto.randomBytes(16).toString('hex');
req.session.oauthState = state; // Verify in callback
```

Further detail is in `oauth/concepts/state-parameter.md`, which belongs to the plugin's `oauth` skill.